**`last_results` during a held wait call**

In the reference Python async tool loop for the Claude Messages API, `last_results` tracks the results in the last message while no response from Claude follows it:

```python
from anthropic.types import ToolResultBlockParam

last_results: dict[str, ToolResultBlockParam] = {}  # by tool_use id
```

While the loop holds a wait call, leaving Claude's call to the `wait` tool unanswered until a result arrives, the response isn't stored yet. `last_results` then still has the results from before that response. For this reason, decide whether to skip a progress update (new output from a running call) only after `add_response`, which stores the response, has run.